The chat panel of a wine-cellar inventory app shows raw object dumps where the answer should be, because its Java code prints `response.content()` directly once Claude has finished its bottle lookups.

A `BetaMessage` in the Anthropic Java SDK holds a list of content blocks of different types, and `flatMap` selects one type. While the tool loop is running, `contentBlock.toolUse().stream()` yields Claude's tool calls:

```java
List<BetaToolUseBlock> calls = response.content().stream()
    .flatMap(contentBlock -> contentBlock.toolUse().stream())
    .toList();
```

After the loop ends, the same pattern with `text()` prints the final answer:

```java
response.content().stream()
    .flatMap(contentBlock -> contentBlock.text().stream())
    .forEach(textBlock -> IO.println(textBlock.text()));
```

Only text blocks pass the second filter. These types come from the beta package `com.anthropic.models.beta.messages.*`. `IO.println` is JDK 25 style, and on an earlier JDK (the SDK supports Java 8 and later) `System.out.println` replaces it.